**What `your other Claude setup` means in Claude Desktop**

A user who sees `your other Claude setup` in a Claude Desktop message after a move to Claude Enterprise is reading about the app as it ran on the organization's cloud provider. That earlier app is otherwise called Claude (third-party). Whether the user can still choose it at sign-in depends on a decision made for the migration: the administrator either moves all users over to Claude Enterprise, or allows each person to switch between the cloud provider and Claude Enterprise when signing in. Only one of these options is chosen.